Telegram Posts Skills - Automations.app is a plugin listed on the Claude marketplace. It provides 12 Telegram Posts Agent Skills, which are named skills for preparing Telegram posts. According to its listing, the skills cover channel and group briefs, announcements, message formatting, media posts, link digests, discussion prompts, polls, pinned guides, offers, moderation notices, corrections, and approval-ready handoffs. Among the included skills are `telegram-channel-announcement` and `telegram-media-post-brief`.